**"Organize by purpose": structuring custom Claude skills**

"Organize by purpose" is Anthropic's best practice for dividing work among custom skills in Claude. A custom skill is one that a user creates and uploads to teach Claude a specific workflow. The guidance is to create separate skills for different purposes rather than a single skill that is meant to do everything. Each skill can then be toggled on or off individually in Customize > Skills.